An economist needs data from a site that asks automated clients for a real contact. She has a saved allow rule for the command, yet Claude Code blocks the call holding her account email and never offers an approval dialog.

A refusal from Claude Code's privacy mod raises no prompt, whoever is there and whatever the permission mode. Neither a saved allow rule nor auto mode's classifier clears it. The mod's `REFUSAL` message tells the model to use a generic client name, and to ask the person if a site needs a real contact.

She has two ways to send the address. She can set it herself in an environment variable that the script reads. Or she can run the command herself with `!`, which calls the shell tool with no permission check.